# Decision guide: which Claude Code command changes my setup?

Four subcommands of the Claude Code CLI deal with configuration and local state. Match the need to the command.

**"I already have configuration in another coding agent."** Use `claude import [source]`. It opens an interactive session that runs the `/import` command, which brings that configuration into Claude Code, and it takes the same `--dry-run` and `--yes` options as `/import`:

```bash
claude import codex --dry-run
```

Check eligibility first. The command needs Claude Code v2.1.213 or later. It is not offered on Amazon Bedrock, Google Cloud's Agent Platform, Microsoft Foundry or Claude Platform on AWS, and turning off feature-flag fetching also makes it unavailable.

**"I need to set up a Model Context Protocol (MCP) server."** Use `claude mcp`, the command for configuring MCP servers.

**"I want to install or manage a plugin."** Use `claude plugin`, also spelled `claude plugins`, followed by a subcommand:

```bash
claude plugin install code-review@claude-plugins-official
```

**"I want to wipe what Claude Code stored locally for a project."** Use `claude purge [path]`. It deletes state such as transcripts, task lists, debug logs, file-edit history, prompt history lines and the project's entry in `~/.claude.json`. Leaving out the path brings up an interactive list of choices. The flags set how cautious the deletion is:

| Flag | Effect |
| :- | :- |
| `--dry-run` | Previews the deletion |
| `-i`, `--interactive` | Asks for confirmation of each item |
| `-y`, `--yes` | Skips confirmation |
| `--all` | Covers every project |